**Q: Total beginner here. People keep talking about "plugins" for Claude, and also connectors and skills. What actually is a plugin?**

A plugin for Claude is a package. It contains MCP connectors, Agent Skills, or both, so connectors and skills are the building blocks and the plugin is what wraps them. A plugin doesn't need both kinds of content, since either one can be packaged alone.

In its September 25, 2026 announcement, "Build plugins for Claude," Anthropic described plugins as the main way for third-party developers to build extensions for Claude. Someone outside Anthropic who wants to extend Claude builds a plugin and submits it for listing in the Claude directory.